**Q: Volume deleted, space is back. Which commands revive self-hosted Claude Managed Agents on Compose, and am I finished after that?**

Prepare the terminal first: run `unset ANTHROPIC_BASE_URL ANTHROPIC_API_KEY ANTHROPIC_AUTH_TOKEN`, and export `COMPOSE_FILE` and `COMPOSE_PROJECT_NAME` if your stack uses extra Compose files or a custom project name. Then, from the Compose directory, restart PostgreSQL and start the stack:

```bash
docker compose restart postgres
docker compose up -d
```

You aren't finished yet. When the disk was filled by an agent's command, that command can run again, so interrupt its session immediately. After that, free more disk space so that the database and the session volumes, which share Docker's disk, have room to work.